**The file came straight from the Claude Console, so it's safe to deploy even though it defines `anthropic-efs-ingest`, yes?**

No. If the **Connect storage** dialog for Enterprise Frontier Safeguards (EFS, beta) hands you a setup file whose roles have fixed names, such as `anthropic-efs-ingest`, leave it unrun and contact your Anthropic account team. Anthropic doesn't accept a new customer-owned bucket with fixed role names, and buckets with such roles can't receive Transcripts and Safety Cases. On Claude Platform, a bucket that can receive them has role names beginning with `anthropic-efs-<RoleDigest>-`. Review the role names in the CloudFormation template or Terraform file before you run it.